Setting feature policies, building a bootstrap endpoint, getting Azure admin consent, diagnosing a deployment and exporting a user's data are tasks around the Claude Office add-in that each have their own command: `/access-policies`, `/bootstrap`, `/consent`, `/debug` and `/export-data`, in that order. A sixth command, `/entra-app`, is listed alongside them. Together the six make up the commands included in the Claude for Microsoft 365 Install plugin.